Crossing 100,000 prompt tokens multiplies the batch rate by five on Claude Haiku 5.5. At or below that length, a million input tokens cost $0.05 and a million output tokens cost $0.25; beyond it, the figures become $0.25 and $1.25. For comparison, $0.50 per million input tokens and $2.50 per million output tokens is the batch rate of Claude Haiku 4.5. Both models' rates apply to the Message Batches API, which processes Claude API requests asynchronously.